**The prompt shows up last**

During a support call, a help desk technician watches incoming telemetry while a sales manager asks Claude in PowerPoint to rebuild a long deck. Minutes pass and finished tool steps appear, yet the manager's request is absent. The technician suspects data loss.

This timing is how Claude for M365 reports to a custom OpenTelemetry collector, an endpoint that Claude Enterprise organizations and direct-provider deployments can operate themselves. The add-in sends each span (one record in a trace) when that span ends. The prompt is on the turn's root span, `agent.query`, which stays open until the turn ends. That happens when:

* Claude finishes,
* the user presses Stop,
* an error ends the turn, or
* the user starts a new chat.

The technician should look for the prompt once one of these has occurred, since it reaches the collector only at the end of its turn.